**Who needs to finish the egress policy**

"Finish the egress policy" names a follow-up change for one kind of Claude Enterprise MCP tunnel install: a stack that is already running on Helm and whose HTTP forward proxy was added under `mcpServers` in the chart's egress policy. As the second change to that policy, it removes the pods' direct route to Anthropic. Because that route disappears, the change has to wait until the check shows that each pod uses the forward proxy.